**I've been assuming every reporting endpoint in Zoom Contact Center starts with `/contact_center/analytics/`. Does that hold for operation logs too?**

It doesn't. Operation logs are listed with this request, whose operation ID is `listOperationLogs`:

```
GET /contact_center/reports/operation_logs
```

The Contact Center reference in the partner-built Zoom plugin (`anthropics/knowledge-work-plugins`) files it under the Reports V2 (CX Analytics) tag, a group of 11 GET operations. It is the only endpoint in that tag whose path is under `/contact_center/reports/`. The other ten, which are the eight historical dataset endpoints and the two historical log endpoints, all begin with `/contact_center/analytics/`.